# A model's life as recorded by `anthropic_models`

The `anthropic_models` data source of the Anthropic Terraform provider returns a list, `items`, in which each entry is one Claude model. An entry has the read-only attributes `id`, `display_name`, `line`, `max_input_tokens`, `max_tokens`, `capabilities`, `model_lifecycle`, `created_at`, `deprecated_at` and `retires_at`. The last four trace the model's life, and the three dates are RFC 3339 datetime strings.

**Release.** `created_at` holds the time at which the model was released. When the release date is unknown, it may be set to an epoch value.

**Active.** While `model_lifecycle` is `active`, the model is available, accepts new adopters and has no scheduled retirement. Both `deprecated_at` and `retires_at` are `null` in this stage.

**Deprecated.** Once the stage is `deprecated`, organizations with existing access can still call the model, but new adopters cannot take it up and it is headed for retirement. `deprecated_at` is now populated with the time of the most recent deprecation. `retires_at` shows the currently scheduled retirement date, or stays `null` while none is scheduled. That schedule can be revised until retirement occurs.

**Overdue.** The `retires_at` date can pass while the model is still `deprecated`. In that case retirement is overdue and has not yet happened. The lifecycle stage, and not the date, signals retirement.

**Retired.** At the `retired` stage the model can no longer be used, and an inference request naming it fails. `deprecated_at` remains populated, and the entry stays in the catalogue as the historical record of the retirement.